A model ID, a token limit and a list of messages are the values that a simple streaming request to the Claude API sets. C# code might choose `claude-opus-5-6`, a limit of `64000` and the single user message "Write a haiku". The C# SDK bundles these values in a `MessageCreateParams`, the type that `client.Messages.CreateStreaming` takes:

```csharp
Message message = await client.Messages.CreateStreaming(new MessageCreateParams
{
    Model = "claude-opus-5-6",
    MaxTokens = 64000,
    Messages = [new UserMessageParam { Content = "Write a haiku" }]
}).Aggregate();
```